`benign` and `undetermined` are rejected as values of `policy_categories` in a response to a Safety Case. Anthropic's Safety Cases API (beta) returns a 400 error for either one. The field is for categories that the organization confirmed alongside a `violation` determination, such as `cyber`, or `other` if none fits. A finding that there was no violation is expressed with the determination `no_violation`.